**`"configs": {"zoom": {"enabled": false}}` explained**

`"configs": {"zoom": {"enabled": false}}` switches off the `zoom` member of `computer_toolset_20260801`, Claude's computer use toolset, where zoom is otherwise on by default. It reproduces the behavior of a `computer_20251124` entry that left `enable_zoom` unset, since that field defaults to `false`. Add it when the environment has no zoom implementation:

```json
{
  "type": "computer_toolset_20260801",
  "configs": {
    "zoom": { "enabled": false }
  }
}
```

Omitting `configs` altogether accepts the default and lets Claude zoom, and the application then has to implement the action.